**We had a nasty bug get through review last week even though we use /code-review in Claude Code. Now half my team is wondering how good it really is on our codebase. Is there any way to measure that instead of arguing about it?**

Yes. Claude Code has a command called `/eval-builder`, announced in beta on December 14, 2026, that checks how `/code-review` does on your own code. A bug slipping through review is the example Anthropic gives for when to run it. The command works from your old pull requests that introduced bugs you later fixed, and it reports which of those bugs `/code-review` would have caught. The beta is for eligible Claude subscriptions.